Whether a Zoom meeting can take AI Companion questions yet depends on which of four states its AI Query feature is in, and the Zoom Meeting SDK for Windows has one callback per state. A meeting without support triggers `onQueryStateNotSupported()`. A supported but disabled feature triggers `onQueryStateSupportedButDisabled` with an `IMeetingEnableQueryHandler*`. Once enabled and ready to start, it triggers `onQueryStateEnabledButNotStarted` with an `IMeetingStartQueryHandler*`. An active feature that accepts questions triggers `onQueryStateStarted` with an `IMeetingSendQueryHandler*`, as in the partner-built Zoom plugin's example:

```cpp
void onQueryStateStarted(IMeetingSendQueryHandler* pHandler) override {
    // Query is active - can now send questions
}
```